**Q: I found SEP-1036 while reading about MCP elicitation. It says "Final", so can I implement straight from it?**

Use it for background, but don't treat it as your requirements document. SEP-1036, titled "URL Mode Elicitation for secure out-of-band interactions", is a Standards Track proposal for the Model Context Protocol (MCP). Nate Barbettini and Wils Dawson are its authors, and it was created on 2025-07-22.

Final status means that the text is preserved as a historical record of the design as it was accepted. Anything that changed in the protocol after finalization is not reflected in it. When you build an MCP client or server, take the authoritative requirements from the current MCP specification and its changelog, and read SEP-1036 to understand the accepted design and its motivation.